Estimating what prompt caching saves requires the rate of the particular Claude model. Tokens served from cache cost $0.10 per million tokens on Claude Sonnet 5.6 and Sonnet 5.5 and $0.20 on Claude Opus 5.6 and Opus 5.5, which is 0.05× base input in both cases. Claude Fable 5.1 and Mythos 5.1 charge $0.25, and Fable 5.2 and Mythos 5.2 charge $0.20, each 0.025× of base. Remaining models bill roughly 0.1×. These rates are the cache read price.